What does "listed under another ID" look like in practice on Amazon Bedrock? One example involves inference profiles: none of the model's profile IDs begins with the prefix configured on your self-hosted Claude Managed Agents server. A server on the `bedrock` provider may fail to find such a model until you map its ID, and saving an agent returns `model is not supported` if the model isn't found. The setting that holds the prefix is `model_id_prefix`.